**Capping effort for one model in Claude Desktop**

A research lab's operations manager has asked people not to choose the highest effort levels on one particular model, yet they keep appearing as options. He wants the ceiling set in configuration.

Claude Desktop v2.110.0 (2026-09-15) added `maxEffort` to entries in the managed `inferenceModels` list. It accepts `low`, `medium`, `high`, `xhigh` or `max`. Effort levels above the chosen value are hidden for that model in Chat, Cowork and Code and are never requested, and Code sessions are held to the cap.

He adds this field to that model's entry, which hides `xhigh` and `max`:

```json
"maxEffort": "high"
```

Spelling matters, because an unrecognized value caps that model at `low`. The lab's older machines also matter: earlier releases ignore the value and keep offering every effort level, so the cap holds only on devices running v2.110.0 or later.